An on-call engineer sees a database failure that looks familiar. Weeks ago he asked Claude Code about it, but he can't recall how he phrased the question. All he remembers is the long error log he pasted in, which mentioned "deadlock". He has been stepping through old prompts with the `Up` arrow, one at a time.

Claude Code's reverse history search can find a prompt by what was pasted into it. He presses `Ctrl+R` and types a word from the paste, here "deadlock", to locate the earlier prompt. Finding prompts through pasted content this way requires Claude Code v2.1.314 or later.

`Ctrl+R` starts an inline search in the classic renderer and opens a search dialog in fullscreen rendering.